Client documents and privileged conversations with lawyers are out of Claude Tag's reach at one law firm profiled in the Claude Tag guide for startups. What Claude does take on there is case administration in Slack: reminders, status updates and follow-up questions. The firm keeps one channel for each client and one thread for each matter, covering everything from intake and quoting to staffing and follow-up. That firm is Moritz, an AI-native practice promising contracts on the same day, where it puts the industry standard at three weeks or more.